# Self-Test: Claude Desktop Features from July 2026

Answer each question before reading the reply below it.

**1. A keyboard user has moved focus into a page loaded in the Cowork preview pane. How do they get out?**
They press `F6` or `Ctrl+F6`. To get in, they used Tab to reach the "Preview page" control and then Enter. Version 1.19367.0 (2026-07-07) added this keyboard access.

**2. What does the Code preview pane show for a site it cannot display?**
Since v1.21459.0 (2026-07-14), it shows a clear message and an option to open the site in the browser, where it once showed a blank page. A browser-style address bar arrived in that release too.

**3. From which two places in Code can an artifact be pinned?**
The gallery and the artifact viewer. Version 1.21459.0 added pinning along with a gallery filter for pinned artifacts.

**4. Where does a Markdown file delivered by Claude open in Cowork?**
It opens in the document editor, which replaced the plain-text preview in v1.21459.0. That release also put a live word count and a copy button on each document bar above the composer.

**5. When does the copyright-access notice appear, and where?**
It appears in the Cowork session timeline the first time Claude in Chrome operates on certain news publisher sites. It dates from v1.19367.0.

**6. How does a Linux installation receive new versions?**
Through the Anthropic apt repository, using `apt upgrade`, or unattended upgrades where those are enabled. Automatic Linux updates began with v1.19367.0.